**Who makes the Does It Make Sense? plugin, and has Anthropic checked it at all?**

Does It Make Sense? is made by Lex from SigmaStudioz. It appears among the plugins in the Claude marketplace, where its listing is marked "Anthropic verified." The credit for building it goes to Lex from SigmaStudioz, and the verified label is the status that the marketplace shows for it. The listing presents the plugin as a way to explain an existing build, trace its actual behavior back to the end goal, and recommend refinements that are backed by evidence and stay within scope.